Web search citations, the `web_search_result_location` objects returned by the Claude API's web search tool, come with a display requirement. If API outputs are shown directly to end users, citations to the original source must be included. A different rule covers outputs that you modify before display, for example by reprocessing them or combining them with your own material. In that case, display citations as appropriate based on consultation with your legal team.